**Q: What does a failed web search look like in the Claude API's beta Messages format, and which error codes exist?**

The failure sits inside the `web_search_tool_result` block. Its `content` field, which holds an array of results on success, holds an error object instead. That object has `type: "web_search_tool_result_error"` and an `error_code`.

```json
{
  "type": "web_search_tool_result",
  "tool_use_id": "srvtoolu_abc123",
  "content": {
    "type": "web_search_tool_result_error",
    "error_code": "max_uses_exceeded"
  }
}
```

Six codes are defined: `invalid_tool_input`, `unavailable`, `max_uses_exceeded`, `too_many_requests`, `query_too_long` and `request_too_large`. Code that reads these blocks should check whether `content` is an array or an object before it loops over results.